**Glossary: image terms in the Claude Messages API**

*Vision.* Claude's ability to read images as well as text in a Messages API request. Both kinds of input can travel together in one `user` message.

*Image block.* An element of a `user` message's `content` array whose `type` is `image`. A `text` block in the same array can hold the question about the picture.

*Source.* The object inside an image block that says where the picture comes from. Two source types are supported, `base64` and `url`.

*`base64` source.* A source that carries the picture inside the request. Its fields are `type` (set to `base64`), `media_type`, and `data`, which holds the encoded image.

*`url` source.* A source that points to the picture by address. Its fields are `type` (set to `url`) and `url`.

*Media type.* The label for the image's file format. The supported values are `image/jpeg`, `image/png`, `image/gif`, and `image/webp`.

*`@` prefix.* A convenience of the `ant` CLI. Placed in front of a file path, it encodes a binary file as base64 automatically, so a local picture needs no manual encoding step.

The following `ant` command uses most of these terms. It sends a local JPEG to Claude Opus 5.6 in an image block with a `base64` source, followed by a text block with the question:

```bash
ant messages create <<'YAML'
model: claude-opus-5-6
max_tokens: 1024
messages:
  - role: user
    content:
      - type: image
        source:
          type: base64
          media_type: image/jpeg
          data: "@./vision-example.jpg"
      - type: text
        text: What is in the above image?
YAML
```